Guaranteed routing of data through specific geographic regions adds 10 percent to the price of Claude on Amazon Bedrock, turning $60 of usage into $66. What buys that guarantee is a regional endpoint. The lower-priced alternative, a global endpoint, routes dynamically for maximum availability. The choice exists beginning with Claude Opus 4.5, Claude Sonnet 4.5, and Claude Haiku 4.5, and the setup to follow is determined by which of `bedrock-runtime` and `bedrock-mantle` you call.